The `default` and `slack_default` settings levels have empty nested schemas in the Anthropic Terraform provider's `anthropic_beta_claude_tag_slack_workspace` data source. This holds under both `sources.enabled` and `sources.environment_id`, the blocks that name the level each of those settings comes from. None of the four paths below contains an identifier or any other attribute.

```text
sources.enabled.default
sources.enabled.slack_default
sources.environment_id.default
sources.environment_id.slack_default
```